A company deciding how to stand in relation to its market category has four options in one of Anthropic's published marketing guides: invent a fresh category, reframe the one that exists, win it outright, or occupy a niche inside it. Defining and owning a new category is the path for a business that does something genuinely different, and it is described as carrying both high risk and high reward. This list appears in the competitive-brief skill of the marketing plugin, kept in the anthropics/knowledge-work-plugins repository on GitHub.